Dana is designing a database table to track the bulk jobs her marketing tool submits to Claude, and she wonders what she gets back at submission time. She had expected the generated copy itself.

Creating a Message Batch (a group of Messages API requests) with `POST /v1/messages/batches` returns a 200 response describing the batch, not the answers. The JSON object has:

- `type`, always `"message_batch"`
- `id`, for example `msgbatch_013Zva2CMHLNnXjNJJKqJ2EF`
- timestamps `created_at`, `expires_at`, `ended_at`, `archived_at` and `cancel_initiated_at`
- `processing_status`: `"in_progress"`, `"canceling"` or `"ended"`
- `request_counts`: `canceled`, `errored`, `expired`, `processing` and `succeeded`
- `results_url`

Her columns for `ended_at`, `archived_at`, `cancel_initiated_at` and `results_url` must allow null. The `id` column should be flexible, since ID format and length may change. All counts except `processing` stay zero until the whole batch has ended.